**`approval_lock` and the two thread types**

`approval_lock` is a `threading.Lock` in the Python reference client for Claude Managed Agents async tools. Each approval thread holds it while deciding, so a person sees one approval at a time. Those threads are daemons, which means an unanswered approval doesn't keep the program from exiting. Threads that execute custom tools are non-daemon, and a running tool finishes before exit. `approve`, `confirm` and `run` are client functions.

```python
approval_lock = threading.Lock()

# inside confirm(call)
with approval_lock:
    result = "allow" if approve(call) else "deny"

threading.Thread(target=confirm, args=(event,), daemon=True).start()
threading.Thread(target=run, args=(call,)).start()
```